Fatima runs her AWS commands from a jump host that a dozen other engineers log in to and that has endpoint monitoring installed. She is about to create the database for Claude apps gateway, the private endpoint between Claude Code and Amazon Bedrock, with the password typed straight into the command.

Anthropic's AWS example, which is a working example and not a supported production deployment, generates the password like this:

```bash
PGPASS="$(openssl rand -hex 24)"
```

It then passes `--master-user-password "$PGPASS"` to `aws rds create-db-instance`. That literal argument is visible in the process table and in audit/EDR (endpoint detection and response) logs while the command runs. On a shared or monitored host such as Fatima's, the password should go through `--cli-input-json` instead, read from a file with `0600` permissions. The value then stays out of the command's arguments when the Amazon RDS for PostgreSQL instance is created.